**Q: When my `"global"` traffic on the Claude API hits a rate limit, can I retry with a different `inference_geo` to reach a fresh quota? Which regions could I rotate through?**

**A:** Rotating won't give you more room, because rate limits are shared across all geos. A request sent with `"us"` and one sent with `"global"` count against the same limits.

There are also only two values for `inference_geo`, the parameter that controls where model inference runs on Claude 4.6 and later models. `"global"` is the default and lets inference run in any available geography, while `"us"` keeps it on US-based infrastructure. Retrying with `"us"` would change your bill, since US-only inference is priced at 1.1x the standard rate.